`user.interrupt` is the event that interrupts an agent in Claude Managed Agents, which is in beta. In a session with async tools that is at `requires_action`, this event can't share a request with a `user.message` event: the API rejects the message with status 400. The fix is to send the `user.interrupt` event in a request of its own.